**Actively in the Claude marketplace**

Actively is a plugin listed in the Claude marketplace under the description "1:1 account agents for GTM teams." GTM stands for go-to-market, the part of a company that sells to customers and manages those relationships. The "1:1" refers to per-account agents: Actively AI runs always-on agents tied to individual accounts, and the plugin gives users direct access to them from inside Claude. The listing says these agents help drive the next best action and help users win more deals.

The agents draw on two kinds of input, according to Actively's listing. The first is a company's internal context, for which the listing gives three examples: CRM (customer relationship management) data, call transcripts and emails. The second is external signals. The per-account agents synthesize across both, and the listing describes the result as actionable intelligence.

Four roles make up the intended audience. They are SDRs (sales development representatives), AEs (account executives), AMs (account managers) and revenue leaders. What they have in common, in the listing's words, is a need for "deep, contextual account knowledge" available directly inside Claude. The work the plugin is designed to support runs from meeting prep and deal strategy, which concern a particular conversation or opportunity, to territory prioritization, which concerns how attention is spread across accounts.